# Reply to a colleague: one deploy rule, staging now and production later

You asked how to set up a Workload Identity Federation (WIF) rule on Claude Platform so that our GitHub Actions deploys reach the staging workspace today and production next month. One rule can cover both.

A federation rule lets qualifying JWTs from a registered issuer mint tokens that act as a service account. With an `org:admin` OAuth token, call `client.organization.federation.rules.create(...)` in the Python SDK. Anthropic's example rule passes these arguments:

| Argument | Value |
| --- | --- |
| `name` | `"gha-deploy"` |
| `issuer_id` | the `fdis_...` ID |
| `match` | the object shown below |
| `target` | `{"type": "service_account", "service_account_id": "svac_..."}` |
| `workspace_id` | a `wrkspc_...` ID |
| `oauth_scope` | `"workspace:developer"` |
| `token_lifetime_seconds` | `600` |

The `match` value uses a subject prefix and a claim together, which admits deploys from the main branch of `my-org/my-repo`:

```json
{
  "subject_prefix": "repo:my-org/my-repo:ref:refs/heads/main",
  "claims": {"repository_owner": "my-org"}
}
```

Put the staging ID in `workspace_id`, and the rule is enabled there from the moment it exists. The create request must carry either that field or `applies_to_all_workspaces: true`, and the second option is broader than what you described.

Next month, add production with `POST /v1/organizations/federation_rules/{rule_id}/workspaces`, and confirm the result with `GET` on that path. The service account also needs membership in production before federated tokens can act there. If staging should stop working later, send `DELETE /v1/organizations/federation_rules/{rule_id}/workspaces/{workspace_id}` with the staging ID. To inspect or edit the rule itself, use `GET` or `POST` on `/v1/organizations/federation_rules/{rule_id}`.